A bucket to provision and cases to answer: those are the two jobs an eligible organization takes on to use models such as Claude Fable 5.2 while keeping Sealed Safety Data in its own cloud account. The bucket holds prompts, responses, and model reasoning in Anthropic's encrypted format, which the organization's staff can't read. The cases are Safety Cases, flagged by automated safety monitoring and sent by Anthropic for the organization to investigate and respond to. Together these form Enterprise Frontier Safeguards (EFS), which is in beta and isn't covered under a Business Associate Agreement, so protected health information must stay out.